**Q: I assumed that pointing a new workspace at my customer's bucket is what ties the workspace to them. Is there a separate field? I'm on the PHP SDK, and a colleague uses Java.**

There is a separate field. When you create an Enterprise Frontier Safeguards (EFS) workspace through the Claude Platform Admin API, `user_profile_id` links it to a customer, and its value is that customer's user profile ID. The bucket goes in the storage fields.

Capitalization differs between SDKs, including the two your team uses:

| SDK | Name |
| --- | --- |
| Java | `userProfileId` |
| PHP | `userProfileID` |
| C#, Go | `UserProfileID` |

The link can't be changed or removed later, so never reuse the workspace and its user profile for a different customer.